**`ToolReferenceBlock` (Claude Messages API)**

`ToolReferenceBlock` is an object in the Claude Messages API with two fields. Its `type` is `"tool_reference"`, which is also the default. Its `tool_name` is a string with a minimum length of 1 and a maximum of 256 characters, and it must match the pattern `^[a-zA-Z0-9_-]{1,256}$`. That pattern permits only letters, digits, underscores and hyphens.

```
type: "tool_reference"
tool_name: string   pattern: ^[a-zA-Z0-9_-]{1,256}$
```